BlackRock Advisor Center is a plugin listed in the Claude marketplace. Its listing describes it as a set of BlackRock Advisor Center 360° (AC360) skills that work through Advisor Center MCP (Model Context Protocol) tools. The skills cover seven areas: AC360 capability routing, guided benchmark selection, guided portfolio building, portfolio observations and opportunities, wealth projections, portfolio review, and capital gains and tax analysis. The listing page offers an "Add to Claude" link for the plugin.